The CA image procedure for a Claude Enterprise MCP tunnel adds a TLS-intercepting forward proxy's certificate authority (CA) to `tunnel-gateway`, `tunnel-client`, or both. It has five steps, done in this order:

1. Verify the published images, and keep their digests.
2. Save the forward proxy's CA certificate.
3. Write the Dockerfile.
4. Build and push the images.
5. Pin your digests.

You're responsible for keeping the images that you build current.